**Q: I've built loops that solve, check and revise before. What does Anthropic's math-olympiad skill claim to do differently?**

The math-olympiad skill in the claude-plugins-official repository names six features that it says set it apart from generic verify-and-refine:

1. **Dual context isolation:** a verifier sees neither the solver's thinking trace nor other verifiers' verdicts.
2. **Pattern-specific attacks:** verifiers look for particular known mistakes.
3. **Asymmetric vote with a pigeonhole exit:** the vote is 4-to-confirm and 2-to-refute, and no more verifiers launch once the outcome is decided.
4. **Specification-gaming check first:** the skill asks about the intended interpretation before solving.
5. **Calibrated abstention:** it will say "no confident solution" and give partial results.
6. **Presentation pass:** a separate agent finds the cleanest statement of the verified proof.